A maintenance planner's developer wants Claude to reason about what a lookup returned, not just about which lookup to make. He has been adding an extra request after each tool call that says "now reflect on this result" and is searching for a beta header that might replace it.

Claude Sonnet 5.5 (`claude-sonnet-5-5`) can do this on the Claude API with adaptive thinking and no beta header. The model may think before its first tool request and again after it reads tool results, which is called interleaved thinking. In the Anthropic Python SDK, each request passes:

```python
thinking={"type": "adaptive", "display": "summarized"},
output_config={"effort": "xhigh"},
```

The Claude Cookbook's single-tool weather example shows the behavior. After reading the weather result, Claude Sonnet 5.5 produced a second signed thinking block and then its final text answer. Thinking is not guaranteed, since adaptive thinking may skip it on easy requests at lower effort.